When a session behind a newsroom's photo-captioning service is terminated in the middle of a batch, the worker process watching it never frees its slot. It is waiting for the agent's closing turn, which won't come. In Claude Managed Agents (beta) with dynamic workflows, the agent normally takes a turn after a workflow run (a many-piece job it started) ends. A run ended by the session being archived or terminated gets no notice and no turn; `session.status_terminated` follows instead.

The client loop therefore needs a second exit, with no check on open runs. In Python, where `open_runs` is the set of unfinished run IDs:

```python
case "session.status_idle":
    if not open_runs and event.stop_reason.type == "end_turn":
        break
case "session.status_terminated":
    break
```

The termination branch leaves the loop whether `open_runs` is empty or not.